A preview card appears, and nothing in the store is altered yet, when an operator's assistant proposes a campaign, promotion, inventory action, price change, or listing update. The server generates an ID for the proposal, which waits for a person's sign-off given somewhere other than the conversation. Writing consent in a chat message does not count as that sign-off. Such a pending proposal is called a staged change, and every write from the merchant agent in the open-source Claude for commerce blueprint takes that form.